A junior developer at a bank sends Claude Code a message and gets an error saying the organization's policy blocked the request. He isn't sure whether the session is finished or how to keep working.

Claude Code 2.1.325 added a line under that error that says how to continue, and it gives two routes. He can run `/rewind` and change the message that was blocked, or he can run `/clear`:

```
/rewind
/clear
```

The line appears when the organization's policy is what blocked the request.